**Another bot posted in our Slack channel and Claude Tag reacted to it. Where does that post show up in the export?**

I pull Claude Tag transcripts from the Compliance API remote session endpoints for our Claude Enterprise organization, and I expected only human turns under `user`.

**Answer:** Look among the `user` messages. In Claude Tag, Slack posts from other bots and messages from other Claude sessions can reach a session outside a person's turn. The remote session transcript returns most of them with the `user` role, plus a `delivery` object. That object describes how the message arrived and names the sender where the sender was recorded. Two hedges apply: this covers most such messages rather than all of them, and the sender is not always recorded.